**Worked Example: Reading the Micro1 and Legal Soft Hiring Numbers**

Technical hiring is one of the processes that Anthropic examined in "Building AI agents for startups" (November 3, 2025). Two linked cases show a platform and one of its users.

**Step 1: The platform.** Micro1 is a talent sourcing platform. The article reported that it conducted 3,000+ AI-powered interviews daily using Claude and reduced recruitment costs by 85% compared to traditional methods. When AI-screened candidates went on to human interviews, pass rates were 5x higher.

**Step 2: The customer.** Legal Soft adopted Micro1's Claude-powered technical interview platform. Its interviewing team went from 33 staff members to 12, and it kept up 10,000 candidate screenings per month. The article reported annual recruitment savings of over $400,000 and a 30% improvement in EBITDA margins (EBITDA is earnings before interest, taxes, depreciation and amortization).

**Step 3: The arithmetic.** Subtracting 12 from 33 gives a team smaller by 21 people. Dividing 10,000 monthly screenings by team size gives about 303 per staff member before and about 833 after. These derived values are calculations from the reported figures and were not themselves published.

**Step 4: The link to the argument.** The article holds that agents differ from traditional AI tools, which require constant human direction to turn information into action. Agents can run a business process autonomously with human-in-the-loop oversight. In the Micro1 case, the AI conducted screening interviews, and screened candidates then reached human interviewers.